The Desert Rose theme, part of the theme-factory skill in Anthropic's anthropics/skills repository, has a palette of four colors. Each one has a name and a hexadecimal color code:

- Dusty Rose: `#d4a5a5`
- Clay: `#b87d6d`
- Sand: `#e8d5c4`
- Deep Burgundy: `#5d2e46`

These four entries make up the whole color palette listed in `skills/theme-factory/themes/desert-rose.md`.